`bypassPermissions` mode in the Claude Agent SDK still sends certain calls to `canUseTool`, the callback your app provides for calls that need approval. The calls that fall through are:

- Connector tools that your organization set to `ask`
- Tools that require user interaction
- Recognized critical-path removals
- Bash commands flagged `Dangerous rm operation not ruled out`
- Custom tools that your application marks `always_ask`, when the session isn't a cloud session